**Choosing a host and a Claude Code release for the gateway server**

A Windows machine can't be the server, and a Mac is usable just for local development; a real deployment needs the native Linux binary. The version floor is v2.1.195, and upgrading the server alone isn't enough, since each developer's Claude Code install must also meet it. Anyone on an older build can run `claude update` to get the newest release. These platform and version limits apply to Claude apps gateway, Anthropic's self-hosted gateway for Claude Code.